A reviewer at a chemical-engineering training publisher is labeling benchmark results by model and writes "100% Claude Fable 5.1" beside the August 2026 chart-reading scores. That label is slightly wrong. In Anthropic's August 2026 Chartography runs on Claude Managed Agents, under the platform's launch serving settings, Claude Opus 5 sometimes answered in place of Fable 5.1 after a safety stop. When Fable 5.1 ran alone on August 24, Opus 5 answered two charts per run after a safety refusal. When Fable 5.1 served as advisor (the second model that the working model consults) on August 30, 4 of its 219 replies came from Opus 5, each after a production safety filter stopped the advisor's own reply. The label should note these substitutions and tie them to those August runs and settings.